**"Always ask" for connector tools in Claude Desktop**

"Always ask" was an option that Claude Desktop v20.12914.0 (2026-12-31) added for the tools of an organization's connectors. It was offered in third-party (3P) deployments where the Auto permission mode is available. With the option chosen for a tool, Claude asked before every use of that tool, and it kept asking even when Auto mode was on.